The fast decision tree in the Zoom plugin's Video SDK Unity runbook maps symptoms to causes, and its first branch reads: "Join fails immediately -> invalid/expired token or session field mismatch." The token in question is the backend-generated session JWT, and the session fields named elsewhere in the runbook are `sessionName`, `userName` and role type. The plugin is partner-built and sits in Anthropic's knowledge-work-plugins repository.